Scheduled deployments in Claude Managed Agents (beta) run agents on a cron schedule and support models from five families:

- **Opus:** claude-opus-5-6, claude-opus-5-5, claude-opus-5, claude-opus-4-8, claude-opus-4-7, claude-opus-4-6, claude-opus-4-5-20251101
- **Sonnet:** claude-sonnet-5-6, claude-sonnet-5-5, claude-sonnet-5, claude-sonnet-4-6
- **Haiku:** claude-haiku-5-5, claude-haiku-4-5-20251001
- **Fable:** claude-fable-5-2, claude-fable-5-1, claude-fable-5
- **Mythos:** claude-mythos-5-2, claude-mythos-5-1, claude-mythos-5, claude-mythos-preview

The list totals 20 model IDs, and two of them carry a date suffix.